`onInviteByPhoneStatus` and `onCalloutJoinSuccess` are the phone callbacks of `IZoomVideoSDKDelegate`, the session event interface of the Zoom Video SDK for Linux. The first receives a `PhoneStatus` and a `PhoneFailedReason`, and the second a user and a phone number. The API reference in the partner-built Zoom plugin (anthropics/knowledge-work-plugins) lists one more method under its own "CRC" heading, `onCallCRCDeviceStatusChanged`, which takes a `ZoomVideoSDKCRCCallStatus`.

```cpp
// Phone
virtual void onInviteByPhoneStatus(PhoneStatus status, PhoneFailedReason reason) = 0;
virtual void onCalloutJoinSuccess(IZoomVideoSDKUser* pUser, const zchar_t* phoneNumber) = 0;

// CRC
virtual void onCallCRCDeviceStatusChanged(ZoomVideoSDKCRCCallStatus status) = 0;
```